# Worked example: tracing advisor cost in a long Claude Managed Agents session

A team runs a backend agent with Claude Managed Agents (beta) on the Claude API. The agent has an advisor, a second model that the primary thread consults for guidance. It was created with the Python SDK:

```python
agent = client.beta.agents.create(
    name="Backend engineer",
    model="claude-sonnet-5",
    system="You implement backend features end to end. Consult the advisor before major backend design decisions.",
    multiagent={
        "type": "multiagent_20261001",
        "advisor": {"type": "enabled", "model": "claude-opus-5-6"},
    },
)
```

After a long session, the team examines what the advisor contributed to the bill.

**Which rates?** Consultations are billed at the advisor model's rates, so here the `claude-opus-5-6` rates apply to them.

**Where are the tokens?** Each advisor thread's usage shows them. The session's usage totals already include them, so adding advisor thread usage to those totals would count the tokens twice.

**Does a budget cover them?** Yes. Consultations draw on a session budget at the advisor model's list price. The budget amount is in cents, so "500" means $5.

**Why was the last consultation larger than the first?** The advisor receives the primary thread's conversation up to that moment. A longer conversation means more input tokens.

**Is there caching to switch on?** No. The advisor's prompt caching is automatic.

The team decides to drop the advisor and sends this agent update:

```json
{"multiagent": {"type": "multiagent_20261001", "advisor": {"type": "disabled"}}}
```

Because the agent already has the `multiagent_20261001` type, `subagents` and `workflows` keep their stored values without being resent. Merely leaving `advisor` out would have kept the advisor in place.